**I recall Qodo's command-line agent taking first place on SWE Bench Verified. Is that accurate?**

What Anthropic's customer story reports is a top 5 placement, not a first-place finish. The agent is Qodo Command, Qodo's Claude-powered CLI agent, and the story says it reached the top 5 on the SWE Bench Verified benchmark. Qodo Command is meant for complex bugs: it traces intricate code paths to identify fixes that would take engineers hours to find manually. The story also lists it, together with the IDE extension Qodo Gen, as a tool for planning and code generation.